The Asana Work Graph is a data model, proprietary to Asana, that captures work-related relationships, context and information across an entire organization. Anthropic's customer story on Asana describes it as providing the structure that allows AI to access the context needed to surface reliable, accurate insights. Asana integrated Claude into this data model.